Within risk detection for self-hosted Claude Managed Agents, automatic pause divides the work between Claude and your server. Claude reviews sessions and sends findings back, and your server is the one that pauses agents. The server does so automatically only when automatic pause is turned on. After an automatic pause, the agent stays paused until an administrator resumes it.